**Q: Say I'm chatting with Claude, I check out a carrier with FlitIQ, and I like what I see. I assume I have to switch over to the FlitIQ app to add it to my list?**

You don't have to switch. FlitIQ Pro and Team subscribers can save carriers to their FlitIQ pipeline directly from a Claude conversation. The plugin, FlitIQ — FMCSA Carrier Intelligence, includes a tool named `flitiq_save_carrier` alongside tools such as `flitiq_search_carrier`, `flitiq_get_safety`, and `flitiq_get_insurance`. Looking up a U.S. motor carrier, checking its CSA safety scores, verifying its insurance, and saving it to the pipeline can therefore all happen inside Claude. A Pro or Team subscription is required for the plugin as a whole.